Which agent is asking, and which organization does it belong to? For Claude Managed Agents, an OAuth authorization server gets both answers from one short-lived JWT that follows a format based on the draft specification draft-carleton-workload-authz-grant. That JWT is the workload authorization grant, a beta feature offered by request. Don't expect a verifier written for it to accept Claude Tag tokens: those are formatted differently and won't pass the same checks.